**I assumed a Claude Code cloud session would pick up the config from my machine, since I'm signed in to the same account. Doesn't it?**

It doesn't. A Claude Code cloud session runs on a cloud VM and uses the repository only, so your local configuration is not part of it. When a task relies on your local config, tools, or environment, pick one of two alternatives. The first is an ordinary local Claude Code session. The second is a local session with Remote Control, which adds the ability to chat from claude.ai or the mobile app. In both, the code runs on your machine, your local config applies, and network access is whatever your machine's network provides.